Two of the three points in a drafted investment thesis are sharp, but the second could describe any software company. A venture associate considers deleting the whole section and asking for it again from scratch.

A follow-up message is the more direct route. Drafts in Claude for Word, Anthropic's Microsoft Word add-in for Pro, Max, Team, and Enterprise plans, can be refined with feedback that points to specific data. The associate types: "Too generic on point two. Use the customer count from the deck." The prompt names the weak passage, says what is wrong with it, and identifies the figure to use and where it comes from.

If the revision arrives as a tracked change, the associate reviews it, including the customer count, before accepting it.